**Close to the users, or close to the encryption?**

Every resource for a Sydney surf-forecast app is placed near its users, so the developer assumes that an Australian region would also be the fastest spot for the key that protects the app's data stored at Anthropic.

For customer-managed encryption keys (CMEK), nearness to users is the wrong measure. The caller is Anthropic, which asks the customer's key management service (KMS) to wrap and unwrap data keys. On Claude Platform and Claude Enterprise, Anthropic processes all encryption operations in US regions.

A key outside the US is allowed, at some cost in latency. If speed matters most, the developer should check Anthropic's CMEK setup page for the chosen KMS (AWS KMS, Google Cloud KMS or Azure Key Vault), since each one names the lowest-latency regions.